**Worked example: long tasks on a build box with Amazon Bedrock**

A team uses Claude Desktop on third-party (3P) with Amazon Bedrock. Its code lives on a Linux build box, so the administrator plans SSH remote sessions: Code sessions whose Claude Code engine runs on the build box while the interface stays on each laptop. The laptops meet the minimum version, Claude Desktop 1.40609.0, and the build box goes on `sshHostAllowlist`.

*Credential.* The team works with an AWS profile. SSH remote sessions on Amazon Bedrock can use a named profile, and the host needs a profile of the same name. Commands that Claude runs on the host can use the same credentials, so the administrator reviews what those credentials permit.

*Connections and software.* The administrator pre-configures the connection with `sshConfigs`. She also preinstalls the remote server, which starts the engine, and Claude Code on the build box, and plans to keep both up to date.

*Dropped connections.* Developers close their laptops during long tasks. The engine can keep running while Claude Desktop is disconnected, and three options apply to disconnects and time limits:

- keep a long turn running
- alert the user
- limit how long engines run with no connection

One kind of pause remains part of the design. Permission prompts appear in Claude Desktop, and the engine waits on the host until the user answers.

*Picking work up again.* On Amazon Bedrock, a session that is saved on the host can be resumed, which the team uses to return to earlier work on the build box.